Kenji, a freelance web designer, saved a new Markdown file for a Claude Code shortcut, opened the list of available commands, and could not find it there.

The testing guide in the plugin-dev plugin's command-development skill (anthropics/claude-plugins-official) treats "Command not appearing in /help" as a common issue with slash commands and gives four steps:

```bash
# Check file location
ls -la .claude/commands/my-command.md

# Check permissions
chmod 644 .claude/commands/my-command.md

# Check syntax
head -n 20 .claude/commands/my-command.md

# Restart Claude Code
claude --debug
```

Each step addresses a different possible cause. The `ls -la` line shows whether the file is in `.claude/commands/`, `chmod 644` sets its permissions, and `head -n 20` prints the first twenty lines so that Kenji can inspect the syntax. The last step restarts Claude Code with the `--debug` flag. He uses his own file's name in place of `my-command.md`.